A developer who calls Claude through the SDK may want declined requests resent to a different model without writing retry logic. One setting on the SDK client provides that. The costs of the convenience are that the feature has beta status and that every retry goes out as an additional request. Among the approaches to retrying after a safety classifier's refusal, this is the one named client-side fallback.